Ask Analytics, the connector that lets Claude search Rystad Energy's analytics library, has an access requirement. The user needs an active Rystad Energy subscription, and that subscription must carry the Ask Analytics entitlement. Signing in is done with the Rystad credentials that the user already has.